Faster model options for Claude Code are controlled in a Claude Enterprise custom role by the Fast mode capability, a different entry from the Claude Code capability that provides access to the tool itself. Finding and fixing security vulnerabilities in code with Claude has a third entry, Claude Security. Members also need Claude Code cloud sessions turned on before they can start fixes there.